Every firewall rule at a wind-farm operator must be labeled "permanent" or "temporary". An engineer connecting Claude to turbine-telemetry tools needs a label for each outgoing connection.

The components of the MCP tunnel stack in Claude Enterprise use the network at different times, which settles the labels:

- `tunnel-client`, the tunnel client, holds long-lived connections to `elm.relay.anthropic.com` and `maple.relay.anthropic.com` at runtime, on 443 TCP.
- `mcp-proxy`, the stack's proxy, connects to your MCP servers at runtime, on the ports and protocols configured in your routes.
- `setup`, the setup component, reaches `api.anthropic.com` on 443 TCP on each run with a setup token.

The first two rules must stay open while the tunnel runs. The third is not a one-time need: a later CA (certificate authority) replacement is another such run, so a closed rule has to be reopened for it.